**Q: Okay, I did my one round with AI for the 4D exercise and have some output in front of me. What now?**

Now you reflect. In Claude Academy's AI Fluency for Builders course, the last part of the 4D Framework exercise has you look at what you got back and consider it in terms of the four competencies: Delegation, Description, Discernment, and Diligence.

Ask yourself which competency felt natural and which one caught you off guard. Then note one thing you would do differently on the next pass. For example, you might find that stating your request (Description) came easily while evaluating the reply (Discernment) surprised you. The exercise asks for a single change to carry into the next attempt.